**`ant` exits with an error, and I can't tell which credential it picks**

*My Google Cloud settings for Claude Models on Google Cloud (Anthropic managed) look right, yet the `ant` CLI stops with an error. Ideas?*

Check for stray Anthropic credential settings. Two examples make the CLI stop. One is having only some of Anthropic's federation variables set: `ANTHROPIC_FEDERATION_RULE_ID`, `ANTHROPIC_ORGANIZATION_ID`, `ANTHROPIC_SERVICE_ACCOUNT_ID`, `ANTHROPIC_IDENTITY_TOKEN`, and `ANTHROPIC_IDENTITY_TOKEN_FILE`. The other is naming a configuration profile that doesn't exist through `--profile` or `ANTHROPIC_PROFILE`.

As for which credential it picks, the CLI prints a note naming the one it uses when more than one is set. For this offering, leave the federation variables, the profile, any API key, and any authentication token unset.